**Someone gave me a GitHub link to a bunch of Claude plugins. How do I get them to show up?**

That link is probably a plugin marketplace, which is a Git repository that contains plugins. Open the plugins page at claude.ai/customize/plugins, select **Add > Add marketplace**, and enter the repository URL, in a form like this:

```
https://github.com/your-org/your-plugins
```

For GitHub, the `owner/repo` shorthand works too. Once the marketplace is added, its plugins appear alongside the others on the page.

Anthropic's directory checks don't cover plugins added from a marketplace URL, so add only marketplaces you trust. On Team and Enterprise plans, an Owner controls whether members can add their own plugins.